**Questions and Answers: Why LaunchNotes Standardized on Claude in Amazon Bedrock**

LaunchNotes is a software company whose products include a product announcements platform and Graph, a developer productivity solution for engineering teams. The answers below come from statements by its executives in an Anthropic case study.

**Why did LaunchNotes pick Claude for Graph?**
The company had already used Claude in its core product announcements platform and had seen its impact there. CEO Tyler Davis said that without Claude, LaunchNotes might not have felt confident enough to bet on Graph. "Having a platform our engineering team was familiar with made all the difference," he said, adding that Claude enabled the business to attack an entirely new market opportunity.

**What does the company value most about Amazon Bedrock?**
Davis answered directly: "What we value most about Bedrock is the straightforward access to the Anthropic foundational models while keeping our customers' data within our control." The consequence, he said, is that the team can focus on building a great user experience while ensuring that data privacy and security are sound.

**Which technical benefits did Davis name?**
Bedrock enabled deeper integrations with LaunchNotes' database and search infrastructure, he said, so real-time updates could scale more efficiently. On availability, his words were: "Cross-region inference has allowed us to maintain true high availability." He also noted that LaunchNotes' teams had been building systems in Amazon Web Services (AWS) for years.

**Did the choice extend to LaunchNotes' own staff?**
It did. According to COO Jake Brereton, when LaunchNotes switched to Claude, everyone on the 16-person team was asked to stop paying for other AI tools and to standardize on the team plan.